**Q: We verified the Claude Enterprise MCP tunnel signatures at first install. Upgrades go through Argo CD, so is there any reason to run cosign again?**

Yes, run it before each install or upgrade. Anthropic's release workflow signs the Helm chart and both images, `tunnel-gateway` (the proxy) and `tunnel-client`, but Argo CD doesn't check those signatures. Neither does Helm or Docker. Check the release you're moving to with cosign 3 or later before deploying it.

Forward proxy users have one more task. If you built images for a forward proxy on a release different from the one you're verifying, build the images again on the verified release.